**What's the minimum VS Code extension version for Claude Code mods to draw in the chat panel?**

Version 2.1.299. The chat panel of the Claude Code VS Code extension draws for mods from extension version 2.1.299 onward, so with anything older a mod's drawing doesn't appear there, although its other hooks still run. To see which version you have, open VS Code's Extensions view, which is also where you update the extension. One further condition applies between 2.1.299 and 2.1.304: an extension older than 2.1.304 draws nothing for mods when the session doesn't fetch feature flags, as with sessions on Amazon Bedrock, Google Cloud's Agent Platform or Microsoft Foundry.